**`"updates"` versus `"omitted"` in thinking `display`**

The `display` field of Claude's `thinking` parameter decides what a `thinking` block holds. Under `"updates"`, a beta value enabled by `thinking-display-updates-2026-08-18`, every `thinking` block that has text is a progress update, and an application can show it to the user. Under `"omitted"`, all `thinking` blocks come back empty. The difference matters to an agent loop that counts silent steps by looking for thinking text, because with `"omitted"` that count would be wrong.

```python
thinking={"type": "adaptive", "display": "updates"}
```